# Review comments on a Slack cleanup runbook that involves Claude Tag

An admin drafted steps for winding down a team's workspace on Slack Enterprise Grid. The comments check each line against what happens to Claude Tag's data on Anthropic's side.

> 1. Deactivate departing members; this clears their Claude data.

Incorrect. Deactivation deletes nothing: the account link, direct-message conversations and notes, and their messages in channel transcripts remain. Their channel routines keep running, and routines from one-to-one direct messages run until they're removed from the Claude organization.

> 2. Delete the team's channels to remove everything Claude saved.

Partly right. Each channel's sessions and transcripts (archived ones included), channel memory, and scope with its routines and artifacts are deleted. Workspace notes from public channels, and anything made under the workspace scope, persist until deleted or until the workspace is disconnected.

> 3. Uninstall the Claude app from the workspace.

Normally this matches disconnecting the workspace, also deletes the installation credential, and stops Claude; bundles and one-to-one direct message routines stay. Check the Grid first. If it's connected to Claude and an org-wide installation includes this workspace, Claude keeps responding and the data might not be deleted. Add a prior step: a Slack Org Owner or Org Admin removes the workspace from the org-wide installation. If the data should be kept instead, don't touch the workspace's own installation.

> 4. Alternatively, have a Grid admin remove the org-wide installation.

Not equivalent. Whether done for one workspace or the entire grid, this stops Claude but deletes no data. An Owner must disconnect the grid, or a workspace with its own pairing, in the Claude admin settings.